To get a laundromat chain's machine-fault explainer connected to the Claude API, a contractor is about to build a public copy of the identity server's internal metadata page. The server's public-key file is already reachable from the internet, so the copy is unnecessary.

Workload Identity Federation, Claude Platform's exchange of a signed JWT for a short-lived Anthropic token, has a mode for an identity provider whose OIDC discovery document is missing or internal-only while its key set (JWKS) is publicly reachable. Register the issuer with this `jwks` value in place of the default `discovery`:

```json
{ "type": "explicit_url", "url": "https://..." }
```

Anthropic fetches the JWKS straight from `url`. It never connects to `issuer_url`, which is used only as a string to compare with the JWT's `iss` claim. The two must still be equal byte for byte.